October 7, 2027 is the earliest retirement floor among the latest Claude models, and it belongs to Claude Haiku 5.5. Next is November 9, 2027 for Claude Fable 5.2; both of these models have June 2026 as their reliable knowledge cutoff and training data cutoff. The latest floor, December 21, 2027, goes with October 2026 cutoffs and applies to Claude Opus 5.6 and Claude Sonnet 5.6. Each is a "not sooner than" date valid on Anthropic-operated platforms, while partner-operated platforms choose their own.